Six topics, each with its own notebook tutorial, make up one of Anthropic's courses on using Claude through the Anthropic SDK. A student begins with getting an API key and making simple requests, then turns to working with the messages format. The third notebook compares capabilities and performance of the Claude model family, and the fourth is about understanding model parameters. Working with streaming responses and vision prompting are the last two listed. The course that holds these six notebooks is "Anthropic API fundamentals", found in the GitHub repository anthropics/courses.